# Troubleshooting sign-in on a connection that uses the Entra broker

These entries cover organizations whose sign-in flow is `broker`, meaning that Claude Desktop on 3P signs in to Microsoft Entra ID through the operating system's identity broker.

## Claude Desktop shows `AADSTS7000218`

**Cause:** the Entra app registration has **Allow public client flows** set to No. Brokered token requests carry no client secret, so Entra ID needs this setting.

**Fix:** under **Authentication**, change it to **Yes**.

## Claude Desktop shows `AADSTS50011` or `AADSTS900971`

**Cause:** the broker redirect URI for the user's platform is absent from the app registration, or it differs from the required value. The match must be exact.

**Fix:** add or correct the URI under **Authentication → Mobile and desktop applications**.

## Claude Code doesn't start after a developer signs in to the organization

**Applies to:** Claude Code in the terminal, managed from the Enterprise Admin Console, with a gateway or an Amazon Bedrock proxy.

**Cause:** terminal Claude Code can't use the broker. While **Allow Claude Code to sign in with the browser instead of the Entra broker** is off, it has no way to use the gateway or proxy, and it starts only when the developer's computer sets a provider itself.

**Fix:** set a provider on the computer, or have an administrator set up browser sign-in and turn on that switch.

## Claude Code refuses every prompt after the switch is turned on

**Cause:** this is expected on a gateway or Amazon Bedrock proxy connection. At the signed-in developer's next start, the gateway or proxy replaced their provider settings and `apiKeyHelper`.

**Fix:** the developer approves the gateway's address and signs in with `/login`.